**Q: I'm writing test cases for a Claude Mythos 5 to Claude Mythos 5.2 upgrade. Which 400 errors should they target?**

Cover four areas, the same ones that apply when moving from Claude Fable 5 to Claude Fable 5.2:

1. **Forced tool choice.** A `tool_choice` of `any` or `tool` returns a 400 error.
2. **Edited history.** Changing the `system` prompt, `tools` or earlier messages invalidates the `thinking` blocks that follow, and sending those blocks back gets a 400 error by default.
3. **Computer use.** `computer_20251124` returns a 400 error everywhere except Amazon Bedrock. Declare the `computer_toolset_20260801` toolset instead.
4. **Advisor tool (beta).** When Claude Mythos 5.2 is the executor, the advisor's `model` must be `claude-mythos-5-2` or `claude-fable-5-2`.